Which site do you open to remove a Claude management key that your program no longer uses? The kind of key decides. If it belongs to a Claude Enterprise organization, go to claude.ai, because it is an Enterprise Admin API key. If it belongs to a Claude Console organization, go to the Claude Console, because it is a Console Admin API key. This deletion is the last of the three steps for replacing an Admin API key, after the new key is created and its calls succeed.